A recipe-planning app written in Python wraps each Claude API call in its own loop of three tries. During a brief outage, the developer sees far more outgoing requests than the loop should produce.

The Claude API SDKs already retry on their own. With default settings, a failed request is tried up to two more times, for three attempts in all, so a home-made loop multiplies that number. The developer can delete the loop, or keep it and switch the SDK's retries off by setting the count to `0`.

The count is a client setting, and its spelling depends on the language:

| SDK | Setting |
| --- | --- |
| Python | `max_retries` |
| TypeScript, PHP | `maxRetries` |
| Java | `.maxRetries()` |
| C# | `MaxRetries` |
| Go | `option.WithMaxRetries()` |
| Rust | `.max_retries()` |

The same setting raises the count when two retries are too few.